# Review comments on a group cleanup plan for Claude Enterprise

The plan under review comes from an admin whose Claude Enterprise organization uses SCIM directory sync with group mappings enabled, meaning identity provider (IdP) groups are mapped to roles.

> **Step 1:** Sync the parent group "Engineering," which contains the "Backend" and "Mobile" groups, so that all engineers appear in Claude.

Claude recognizes direct memberships only and ignores group-inside-group relationships pushed through SCIM. The Backend and Mobile engineers would appear as direct members of Engineering if your provider flattens nested memberships before pushing them, which some providers do. Check your provider's SCIM behavior first.

> **Step 2:** Set each engineer to "Custom" on the Members page.

This will not last. In this configuration the IdP group-to-role mapping determines roles, so the next full sync returns each engineer to the mapped role. Access works until then, and no audit log entry records the reversion, so the loss looks unexplained. Put the engineers in an IdP group mapped to "Custom" in Organization settings > Organization and access, and then run a sync.

> **Step 3:** Delete the old manual group "Eng-legacy" to remove former engineers from the organization and clear its custom roles.

Deletion does neither. The members remain in the organization, and the custom roles are unaffected. What "Delete" (in the menu button to the right of the group) does remove is the group's access to projects shared with it. Members without another path to those projects lose them, so review those shares beforehand. This option applies because the group is manual; a SCIM-synced group can't be deleted in Claude.